**Values that JSON outputs can deliver whole**

JSON outputs (`output_config.format`) constrain Claude's response to a JSON schema, and when streamed they can deliver certain values in a single piece. Three kinds of value behave this way. The first is a list of strings or numbers. The second is a string whose schema uses `enum`, `const`, `format`, or `pattern`. The third depends on the platform: on Claude Models on Google Cloud (Google managed) or Amazon Bedrock, any long string can arrive all at once.